The `beta` files namespace, `client.beta.files`, has one necessary role when working with Claude Managed Agents (beta) files: it lets the session-scoped list call pass the `managed-agents-2026-04-01` header that the `scope_id` filter requires. In TypeScript:

```ts
client.beta.files.list({
  scope_id: session.id,
  betas: ["managed-agents-2026-04-01"],
});
```

Uploads and downloads do not depend on that namespace. Both operations work on `client.files` and on `client.beta.files`.